**`Tunnel management API is not enabled` and related setup statuses**

`Tunnel management API is not enabled` arrives with a 403 during MCP tunnel setup in Claude Enterprise, and the fix is to contact your Anthropic account team. A 400 for your organization's configuration goes to the same team. A 400 for a customer-managed encryption key that is disabled or revoked is resolved by having the key turned on again. A 503 needs no new credential: run setup again later with the same token.